A crime-fiction editing app built by Rosa occasionally gets a policy decline from the model she requested. Her backend catches it, picks a second model, resends, and then tries a third, all through nested retry code she dislikes maintaining.

The `fallbacks` parameter of the beta Claude Messages API (`POST /v1/messages`) moves that loop to the server. It is an opt-in, server-side retry on one or more substitute models when the requested model declines for policy reasons. Entries are tried in order: if the first entry also declines, the second is tried, and so on.

```json
{
  "fallbacks": [
    {"model": "FIRST_SUBSTITUTE_MODEL"},
    {"model": "SECOND_SUBSTITUTE_MODEL"}
  ]
}
```

Rosa replaces the placeholders with real model IDs. Some models don't support fallbacks, and on those models a list of fallback models returns a 400 error. She also cannot combine `fallbacks` with `fallback_credit_token`.